**Q: My study partner says Claude for Legal can both quiz me with flashcards and plan my studying over months. True?**

Your partner is right, and the two jobs belong to separate agents in the `law-student` plugin. Flashcard Drillmaster (`/law-student:flashcards`) either generates flashcards or drills you on them, using Leitner-style buckets, meaning cards are sorted into groups by how well you recall them. Study Planner (`/law-student:study-plan`) builds a long-term study plan with scheduled sessions, and the plan adapts to your session history. Both ship in Anthropic's anthropics/claude-for-legal repository, and you run each with its slash command after installing the plugin.